**Connections in Claude Tag**

Connections link a channel to tools that a team already uses, such as GitHub, Google Drive, a CRM, or the team calendar. The person who manages Claude Tag for the channel decides which tools are connected and sets them up. Once in place, a connection works the same for everyone who asks Claude in that channel. If a tool you need is missing, ask whoever manages Claude Tag for the channel to connect it.